During a town hall on Zoom, someone posts the wrong link in the chat, and the community manager wants her moderation dashboard to fix or remove that message while the call is still going. According to the meetings reference in the partner-built Zoom plugin for Claude (repository `anthropics/knowledge-work-plugins`), the Zoom Meetings API places these actions on a running meeting under the `/live_meetings/{meetingId}` prefix:

```
PATCH  /live_meetings/{meetingId}/chat/messages/{messageId}
DELETE /live_meetings/{meetingId}/chat/messages/{messageId}
PATCH  /live_meetings/{meetingId}/events
```

The first call updates a live meeting message (`updateMeetingChatMessageById`), and the second deletes one (`deleteMeetingChatMessageById`). Both need the meeting's ID and the message's ID. The third performs in-meeting controls (`inMeetingControl`). All three belong to the In-Meeting Features tag and are appended to the base URL `https://api.zoom.us/v2`.